**Reference card: a shared core and a specific extra verb**

Files, message batches, and skills on Claude Models on Google Cloud (Anthropic managed) are easier to remember as one pattern with variations. Each resource has four Google Cloud IAM permissions in common: `create`, `get`, `list`, and `delete`. Below, Admin is `roles/claude.admin`, User is `roles/claude.user`, and Viewer is `roles/claude.viewer`.

**Create (Admin, User)**
- `files.create`: `POST /v1/files`
- `messageBatches.create`: `POST /v1/messages/batches`
- `skills.create`: `POST /v1/skills`

**List (Admin, User, Viewer)**
- `files.list`: `GET /v1/files`
- `messageBatches.list`: `GET /v1/messages/batches`
- `skills.list`: `GET /v1/skills`

**Get (Admin, User, Viewer)**
- `files.get`: `GET /v1/files/{file_id}` and its `/content`
- `messageBatches.get`: `GET /v1/messages/batches/{message_batch_id}` and its `/results`
- `skills.get`: `GET /v1/skills/{skill_id}`, its version list, a single version, and that version's content

**Delete (Admin, User)**
- `files.delete`: `DELETE /v1/files/{file_id}`
- `messageBatches.delete`: `DELETE /v1/messages/batches/{message_batch_id}`
- `skills.delete`: `DELETE /v1/skills/{skill_id}`, which removes the whole skill

**The variations**

Files stop at those four permissions. Message batches have a fifth, `messageBatches.cancel`, for `POST /v1/messages/batches/{message_batch_id}/cancel`. Canceling and deleting a batch are therefore authorized separately. Skills also have a fifth, `skills.update`, which governs adding and deleting versions. Both extra permissions belong to Admin and User only.

The totals are four permissions for files, five for message batches, and five for skills. In each family Viewer holds exactly two, the `get` and the `list`, while User and Admin hold the full set. Some of these routes might not be available to your organization, so check feature support.